**How to Set Up the GoodMem Plugin and Try It**

The GoodMem plugin for Claude gives AI agents a place to store and search memories. These steps follow its marketplace listing.

**Step 1: Configure credentials.** Once the plugin is installed, supply your GoodMem credentials in one of two ways. The first is to set two environment variables:

```
GOODMEM_BASE_URL
GOODMEM_API_KEY
```

The second is to say "configure GoodMem" in chat and set them interactively.

**Step 2: Expect a check on provider keys.** GoodMem validates credentials for SaaS (hosted software) providers before it makes API calls. If a key is missing, the plugin gives a clear error message.

**Step 3: Try the example prompts.** The listing suggests four:

1. "Create an embedder using OpenAI text-embedding-3-small" sets up an embedder, the model that converts content into vector embeddings.
2. "Create a memory space called 'project-docs' and ingest this file" makes a named space and stores a file in it.
3. "Search my memories for authentication error handling" looks through what has been stored.
4. "Write a Python RAG pipeline using the GoodMem SDK" asks for code. RAG stands for retrieval-augmented generation, in which retrieved material informs a model's answer.

**Step 4: Consult the built-in references.** Type `/goodmem:help` for setup guidance. The full reference to the plugin's MCP (Model Context Protocol) tools is at `/goodmem:mcp`, and `/goodmem:python` brings up documentation for the Python SDK.